**I've been following the Claude SSO steps for PingFederate, but they don't line up neatly with our install. Did I miss something, and who can help?**

You may not have missed anything. PingFederate configurations vary significantly by version and deployment, so Claude's single sign-on (SSO) steps for it describe only a general approach: an SP (service provider) Connection, an Attribute Contract that includes `email`, and an Adapter Mapping for that email attribute. For PingFederate-specific guidance, contact Claude's Support team. The same goes for any issue with Ping SSO, on PingOne or PingFederate, and you should include your Ping environment details when you get in touch. Configuration values such as the ACS URL and Entity ID come from the WorkOS setup flow in Claude's Identity and access settings rather than from Support.